A fitness app on Google Cloud generates workout plans with Claude Opus 5.6 and wants them to appear faster. The developer has seen figures of $8 and $40 for the quicker option and wonders whether her company will be charged those amounts.

The option is fast mode, which delivers up to 2.5x higher output tokens per second at premium pricing. Who sets the price depends on which Google Cloud offering the app uses.

- **Claude Models on Google Cloud (Anthropic managed):** Anthropic's fast mode prices for Claude Opus 5.6 apply, at $8 per million input tokens and $40 per million output tokens.
- **Claude Models on Google Cloud (Google managed):** Google Cloud sets fast mode prices, including the one for Claude Opus 5.6.

She should first confirm which offering the app calls. For the Google managed one, the budget figures come from Google Cloud's price list.